India's fragmented court data systems, the WhatsApp Business API, multilingual flows and a case identification layer upstream of the language model were the hardest parts of building a WhatsApp helpline for litigants, according to CTO Arghya Bhattacharya. Claude, he said, was the part that "just worked." The Claude API integration took 2 days and a first working prototype was running within 1 week at his nonprofit, Adalat AI.